An MCP server operator who already relies on pre-registration or Dynamic Client Registration does not have to rework either one when URL-based client IDs arrive, because both keep functioning as before. The operator can bring in the new option gradually, and a client that finds no support for it on a server can switch to another registration method. These guarantees make up the backward compatibility promise of SEP-991, the Model Context Protocol proposal created on 2025-07-07, which introduced OAuth Client ID Metadata Documents as a third registration option.